Still available, yet succeeded by a newer model: that is the position of the Opus model released on September 22, 2026. Its retirement is set for no sooner than September 22, 2027, so that date is an earliest bound and not a fixed shutdown day. Teams that depend on it should consider a move to Claude Opus 5.6, the current Opus model. The model in question is Claude Opus 5.5, and the label for this status is "Active (legacy)".